"Raw data instability" is the last of four categories in the Zoom plugin's "Common Issues" guide for the Zoom Meeting SDK on Electron, hosted in the anthropics/knowledge-work-plugins repository. The guide recommends applying bounded queues and worker separation. If the renderer or main process saturates, it advises reducing frame sampling rates. Its third point is to ensure graceful unsubscription when the app leaves a meeting or performs cleanup.